**The final rule of `<investigate_before_answering>`**

Anthropic's `<investigate_before_answering>` sample prompt reinforces something Claude's latest models already do well. Current models, including Claude 4.6 and later models and Claude Haiku 4.5, are less prone to hallucinations, and their answers about code are more accurate and better grounded in that code. The sample strengthens this in agentic coding with its last sentence:

```text
Never make any claims about code
before investigating unless you are certain of the correct answer - give grounded and
hallucination-free answers.
```

Under this rule, investigation comes before any claim about code, and certainty is the only exception.